**Four assumptions about commerce agents, checked against Anthropic's guide**

Ali Shazal and Matthew Koen's guide to commerce agents built on Claude, dated September 2, 2026, qualifies several beliefs a team might start with.

*Is speed what drives business metrics?* Only in part. The authors consistently saw retention, engagement and cart size respond to outcome quality, meaning a relevant answer and a task that actually completed, more than to marginal latency gains. They recommend cutting end-to-end latency by engineering and also cutting perceived latency, the felt wait before the screen does something, with no intelligence spent on either. Watching an agent work reads as progress.

*Does the model with the fastest tokens finish first?* Often it does not. The guide argues that better planning and more efficient tool calls let smarter models use fewer turns, frequently offsetting slower tokens. With complex queries, or more than about five turns per task in production, "the faster model is frequently the smarter one." Traffic decides which that is, so the model should be chosen by sweeping the eval suite.

*Can prompting alone produce reliable UI markup?* Most commerce responses are UI components, and custom tags parsed on the client break down as the surface grows. The model is less well trained on such markup than on tool calls, so nesting lowers reliability. Tag definitions bloat the system prompt and risk regressions, and old conversations become readable only by the custom parser. The guide prefers making each component a presentation tool.

*Is a retry unnecessary on capable models?* No. Setting `eager_input_streaming: true` on a presentation tool's definition streams tokens but removes the server-side schema guarantee. Anthropic's evals found schema violations very rare on Claude Sonnet-class models and up, yet the guide advises wrapping the call in a retry for those that slip through.